**Switching audio between muted and unmuted in Vue 3 with the Zoom Video SDK**

One button can both mute and unmute if it first asks the media stream for its current state. The Vue 3 example in the Zoom plugin for Claude does this with three methods on the Zoom Video SDK stream, held in the `stream` ref: one reports the state and two change it.

```typescript
const muted = stream.value.isAudioMuted();
if (muted) {
  await stream.value.unmuteAudio();
} else {
  await stream.value.muteAudio();
}
```

Muted audio gets `unmuteAudio()`, unmuted audio gets `muteAudio()`, and the function wrapping this check is called `toggleMute`.